**Routing Claude Science inference through another cloud isn't supported**

An organization hoping to send the Claude Science desktop app's model calls through its own cloud tenancy, or through a third-party cloud platform, has no option for doing so; Claude's inference for the app runs on Anthropic's service. Another item on the list of things the app doesn't offer is Enterprise Frontier Safeguards. Access to the standalone app ended December 16, 2026, or January 8, 2027 for Enterprise.